`/v1/organizations/federation_issuers/{issuer_id}` addresses one Workload Identity Federation issuer (`fdis_...`), the record of an OIDC identity provider, in the Claude Admin API. `GET` reads it and `POST` updates it. Updates have a limit for OAuth callers: if the issuer backs a federation rule whose `oauth_scope` is anything other than `workspace:developer` or `workspace:inference`, the caller cannot update it. An issuer behind an `org:admin` rule falls under this restriction.